Support for `async_tools` in Claude Managed Agents depends on tooling versions. Older releases of the Claude SDKs and of the `ant` CLI don't have the field, so use the latest version. If `EnvironmentWorker` or the session tool runner serves the session's tool calls, update it before using async tools, the mode in which the agent keeps working while calls run.